Inter, Roboto, Arial, and system fonts are overused, and purple gradients on white or dark backgrounds are a cliched color scheme. A short prompt can forbid these, along with predictable layouts and component patterns and cookie-cutter design lacking context-specific character. It can request unique fonts, cohesive colors and themes, and animations for effects and micro-interactions. For Claude Opus 4.8, these instructions form a snippet wrapped in `<frontend_aesthetics>` tags, which pairs well with giving a concrete spec or asking for proposed options first.